An urgent email can land in your inbox in the gap between two account checks, and a thread can be misread or its urgency misjudged. Both are known limits of the Claude Duet research preview, the version of Claude you message like a person, running on Claude Opus 5.5. The gap exists because Claude Duet looks at your accounts at set intervals. Since errors are possible, read each draft and each approval request it sends before confirming.